An entity manager hears that the acquired subsidiary may be folded into the parent or wound down, and he wants to know when those filings are scheduled and what else closes out the legal integration.

Anthropic's claude-for-legal repository covers this in the final phase of the workplan generated by the corporate-legal plugin's integration-management skill. Its standard Day 180 legal-owned items depend partly on the entity rationalization decision, the Day 90 recommendation to keep separate, merge or dissolve. If the decision is to merge, the entity merger filing applies. If it is to wind down, the entity dissolution filing applies. Both are high priority, as is full contract novation for contracts that require the acquiror's name.

The last item, at medium priority, is rep survival tracking: noting the upcoming date on which the purchase agreement's representations expire. The phase's target date is the close date plus 180 days.